In Anthropic's knowledge-work-plugins repository, the data plugin's `/validate-data` skill lists calculation checks in its pre-delivery QA checklist. "Aggregation logic" confirms that GROUP BY includes all non-aggregated columns and that the aggregation level matches the analysis grain, meaning the level of detail the analysis works at. "Denominator correctness" confirms that rates and percentages divide by the right denominator and that it is non-zero. "Date alignment" confirms that compared periods have the same length and that partial periods are excluded or noted.